**`cert-renew` and the CronJob's failed Jobs**

`cert-renew` is the rule in the egress policy to check when certificate renewal stops working on a Helm install of a Claude Enterprise MCP tunnel. Alongside it, read the logs of the failed Jobs from the renewal CronJob, `mcp-tunnel-cert-renew`. The same checks apply whether the daily renewal or a manual run failed. Docker Compose operators look at the renewal schedule instead.